**Q: I installed Anthropic's small-business plugin in Cowork and now Trello shows up twice, once as `Trello` and once as `small-business:trello`. What's going on?**

Both entries are the same product on the same server. The plugin's manifest, `.mcp.json`, declares every connector in the router map so that Cowork's plugin page can list them. Cowork registers each declared server under the plugin's name, as in `small-business:trello` or `small-business:hubspot`, and does not always merge it with the same product already connected to your account. You can therefore see an authorized `Trello` beside an unauthorized `small-business:trello`. The plugin cannot make Cowork show one entry, because that is a platform behaviour. Its connector-neutrality file says that until this changes, the plugin behaves correctly with one entry, two, or two where one is unauthorized.